A commitment of zero, or a called-to-date amount that is too low, can be an artifact of the query: some alts platforms compute those columns, and paid-in, only over the period requested, such as the trailing 12 months. The fix is an inception-wide window for cumulative figures, with preference for a stored lifetime total over a computed one. Any windowed number carries its window, and a disagreement between two sources is raised, not quietly resolved. This guidance for Claude comes from `/alts-brief`, a skill in Anthropic's Claude for Financial Advisors plugin.